On Monday, Farid tries to save a change to Claude's setup in #finance-ops and gets an error saying the channel's configuration was suspended by an administrator. He considers waiting for a fresh setup to appear.

Farid is a Claude Tag channel manager, an Enterprise plan role for configuring Claude in assigned Slack channels. The error means the channel's own bundle, the set of credentials, plugins and other access tied to the channel, has been detached from it. While it is detached, the channel's managers can't save settings for that channel.

Waiting won't help, because channel managers don't get a new bundle in this situation. Access returns once the bundle is attached to the channel again. Farid asks an Owner, or a Claude Tag admin, who can attach bundles to channels, to reattach it.